The supplier-bid contract in Anthropic's claude-for-manufacturing plugin records a bid quoted as a lot price with `unit_price: null` and keeps the supplier's wording verbatim in `as_quoted`. Dividing a lot price by quantity is the buyer-side normalisation that the mandated response format exists to avoid. The bid comparison may show the division labelled *derived from a lot price, not quoted*, but it never ranks on that figure. From the contract's sample data:

```yaml
- quantity: 200
  uom: each
  unit_price: null
  as_quoted: "$410 for 200"
```